**The setup is described as seven roles, but the main `aws_iam_role.anthropic` block only makes five. Where do the other two come from?**

They come from a second resource. The Amazon S3 Terraform setup file for a customer-held bucket with Enterprise Frontier Safeguards (EFS) on Claude Platform defines the five retained-data roles in `aws_iam_role.anthropic`, and the transcripts and review roles in `aws_iam_role.transcripts_and_review`:

```hcl
for_each   = local.transcripts_and_review_roles
depends_on = [aws_s3_bucket_policy.retention, aws_iam_role.anthropic]

name = "anthropic-efs-${local.role_digest}-${each.key}"
```

The resulting names are `anthropic-efs-<role_digest>-transcripts` and `anthropic-efs-<role_digest>-review`. Being separate does not make them independent. The `depends_on` line ties them to the five retained-data roles, so a destroy of those five removes the transcripts and review roles as well.